**Q: Our subagent-as-tool version in single-agent-loop-kit held up on the eval. I assume cleanup means removing only the pieces that existed for the old handoff, and not everything connected to the subagent?**

That's correct. In step 4 of the skill in Anthropic's single-agent-loop-kit, a variant that holds earns a recommendation to keep it. Deletion waits until the person agrees at the check-in, and then it covers only what the old handoff alone used. Anything the new tool still runs on stays, and so does anything another subagent still runs on.

The narrow scope follows from how step 4 works: the subagent is not rewritten or removed. It keeps its own context, prompt and tools, and the main agent now reaches it through a tool call instead of a handoff.